The developer of a home-inspection report tool wants to decide where the agent's model requests go. Her company has an internal proxy for model traffic, an account with a cloud vendor, and a direct Anthropic key.

Self-hosted Claude Managed Agents offers a choice of inference provider: the server can send model calls to the Claude API, a cloud provider, or your own model gateway. Two side effects should shape the decision.

First, inspectors send photos as links. A `url` source in a user message loads only when the server calls the Claude API with no model gateway. In any other setup, the model receives just the URL, so the tool would need `base64` sources.

Second, if the server uses a model gateway or Amazon Bedrock in AWS GovCloud, create sessions without async tools.